**`aws_iam_role.anthropic["media-erasure"]`**

The media-erasure role, `aws_iam_role.anthropic["media-erasure"]`, permanently deletes media in the Amazon S3 Terraform setup file for Enterprise Frontier Safeguards (EFS). `ListMediaVersions` gives it `s3:ListBucketVersions`, and this statement gives it deletion:

```hcl
{
  Sid      = "HardDeleteMediaVersions"
  Effect   = "Allow"
  Action   = "s3:DeleteObjectVersion"
  Resource = ["${local.bucket_arn}/media/*", "${local.bucket_arn}/safeguards-data/media/*"]
}
```

Listing is restricted to the same two prefixes. Reading objects, writing objects and KMS actions are all missing from the policy.